Every morning a frontend developer opens a new session in the Code tab of Claude Desktop and finds it on a different model from the one she chose the day before. Beside that model in the picker is a small label, **Set by admin**.

That label means her organization's managed settings, the Claude Code configuration that administrators deploy, name this model in the `model` key. When the label shows, the model comes ahead of her last pick each time a new local session starts, as long as she is able to select it. It is a starting point and not a lock: she can still open the model picker in the row under the prompt box and choose another model for a session. Ending the behavior for good is the administrator's job and begins with removing `model` from the managed sources that set it.